"Who do I ask about this line on our bill?" The question comes from the treasurer of a community theater, whose volunteer developer built a tool that drafts program notes with Claude. The tool uses Claude Models on Google Cloud (Anthropic managed), in which Anthropic runs the Claude API and the theater connects through its own Google Cloud project. Because the model is Anthropic's, the volunteer starts writing to Anthropic.

The right address is Google Cloud Support, at https://cloud.google.com/support. Google Cloud handles access and billing for this offering, and its support team takes three kinds of question: the Google Cloud account, access, and billing. A treasurer puzzled by a charge fits, and so does a second volunteer who has trouble with access to the project.

Anthropic Support is the place for a different set of matters: Claude models, API errors, and rate limits.